**Q: If I have the bot token both in the plugin's config file and exported in my shell, I believe the shell value wins for the Claude Code Discord plugin. Is that correct?**

Correct, the shell environment takes precedence. The variable is `DISCORD_BOT_TOKEN`, and there are three ways to supply it. The first is the plugin's own command, run in a Claude Code session with your token after it:

```
/discord:configure MTIz...
```

That command writes `DISCORD_BOT_TOKEN=...` to `~/.claude/channels/discord/.env`. The second way is to write that same file by hand. The third is to set `DISCORD_BOT_TOKEN` in your shell environment, which overrides what the file holds.